**Sending work to the company's own runners**

Olu is a platform engineer whose company has set up its own environment for Claude Code cloud work. He wants to start a bug fix from his shell and have it run there, chosen explicitly by ID.

The Claude Code CLI flag `--environment <environment-id>` does this. It creates a new cloud session that runs on the self-hosted environment with the given ID. These IDs start with `ccpool_`, which helps Olu check that he pasted the right value:

```bash
claude -p "Fix the login bug" --environment ccpool_abc123
```

The flag requires Claude Code v2.1.224 or later, so a teammate on an older build has to run `claude update` first. It also rejects certain flag combinations, which means Olu should test any longer command before putting it into a shared script.